When a field technician's tablet regains signal, the inspection app on Claude Opus 5.5 reconnects and rebuilds its setup from scratch. The chat messages are identical, yet the Claude API's diagnosis header reports `system_and_tools_changed` with kind `multiple`.

This preserved-thinking break means the system prompt and the tools were both re-rendered while messages stayed untouched. Replayed `thinking` blocks verify only against an unchanged prefix, so re-deriving both invalidates them. The `prefix_diff.py` script shows a system change line and a tools change line together.

Startup, resume and reconnect code paths are the usual source. A connector that lands on request 2 is another typical example. The developer should save the prompt and tool text with the conversation and have the reconnect handler load those stored values. The same replay applies across restarts and across model switches, because neither is a declared boundary.